`supplier-quote-request`, a Claude for Manufacturing skill, takes standard quality clauses and terms from the `## Plant context` section, which is captured during the `onboarding` skill. Approved suppliers by commodity come from the `### Approved suppliers` subsection there. The state of a sourcing event comes from the `## Sourcing events` block on the Open work page, or from a table the buyer pastes. Returned bids arrive as supplier emails (Microsoft 365, read-only), PDFs, spreadsheets or pasted text.